**When `pip` can't tell the age of an index's releases**

Asking Claude to retry the install is the fix when `pip` has no way to check the age of the releases on a package index. This comes up in Claude Science (beta), where some Python installs look at release age and pass over PyPI releases from the last seven days. You can recognize the case by its wording: `pip` says that the index `does not provide upload-time metadata`.